Keep-alives, a longer TTL (the cache duration) and pre-warming all serve a single gap in Claude API prompt caching: the first request that comes after a quiet spell. Because they aim at the same problem, they can be compared with one another directly. None of the three is free, as each one is billed. A fair comparison lists what each option costs beside the number of seconds it removes from that first request.